**One app for streaming, vault credentials, overrides and rosters**

Developers who want to see `event_deltas` streaming, vault credential `injection_location`, per-session `agent_with_overrides` and `multiagent` coordinator rosters working together can find all four in a single Next.js chat. Its state lives entirely in the event log of a Claude Managed Agent session, so neither a database nor a chat framework is involved. That app is the road trip planner quickstart, kept in the `managed-agents/roadtrip-planner` directory of the GitHub repository anthropics/claude-quickstarts.